# Code review: a weekly earnings analyst built on the Claude API

**Goal of the pull request.** An agent compares this quarter's earnings across the top five cloud providers, and analysts return to it over several weeks. The submitted JSON `tools` array was:

```json
{
  "tools": [
    { "type": "web_search_20260209", "name": "web_search" },
    { "type": "code_execution_20260521", "name": "code_execution" }
  ]
}
```

**Comment 1: the pairing is right.** This is the research agent pattern. The question needs current information and nontrivial computation over it. Web search finds the sources, and Claude then writes Python to process, tabulate or visualize the figures.

**Comment 2: remove the local sandbox work item.** The description plans a container on our side for the Python. The code execution tool runs server-side, so we have no client-side sandbox to manage.

**Comment 3: allow for a second search.** The notes assume one search followed by one analysis. The typical flow is search, run code, and optionally search again when the first pass reveals a gap.

**Comment 4: add memory.** Analysts expect the agent to know what was decided last week. The memory tool persists state across conversations, and it belongs in the same array:

```json
{
  "tools": [
    { "type": "web_search_20260209", "name": "web_search" },
    { "type": "code_execution_20260521", "name": "code_execution" },
    { "type": "memory_20250818", "name": "memory" }
  ]
}
```

**Author's question: will memory alter search or code execution?** No. Memory is orthogonal to the other tools and leaves their behavior unchanged. It gives Claude somewhere to record facts and retrieve them later, facts that would otherwise disappear when the context window resets.